At a marketing agency, the operations lead built a set of reusable skills for Claude for PowerPoint and Claude for Word, and the IT admin provisions them to everyone. Account managers have since made their own variations, and decks now come out in five different styles. The lead wants staff to keep running the official set and stop adding new ones.

For Claude for M365 add-ins deployed with third-party platforms, the fit is the `skills.authoring` slug in `disabled_features`, the configuration key that turns off individual features. It blocks creating, editing, and uploading skills. Running admin-provisioned skills is unaffected.

To apply it org-wide, the admin sets the manifest parameter, raises the `<Version>` number, and redeploys:

```text
disabled_features=skills.authoring
```

If only some people should lose authoring, a bootstrap endpoint can return the key per user as a JSON array.